Title, seniority, company size and industry are the four criteria by which the Apollo plugin for Claude Code and Cowork judges a lead against an ideal customer profile (ICP). Matching 2 of 4 earns the label Partial, matching 3 of 4 earns Good, and a match on every one earns Strong. The label appears in the ICP Fit column of the lead table produced by `/apollo:prospect`.